In a managed-agent session with no open Office app, the Market Researcher plugin from the Claude marketplace has a way to create a PowerPoint file. Rather than driving a live PowerPoint document, one of its components writes a .pptx file to disk, an approach that the plugin's listing labels "headless". That component is pptx-author.